A hiking-guide publisher has two jobs that ask Claude for very long output. One saves a finished trail guide to the database. The other passes data along to a custom viewer as it arrives. Both run long, so streaming the Messages API response is recommended for each, and the Anthropic TypeScript SDK offers a style per need.

The database job only wants the complete message, so it uses the stream helper:

```typescript
const stream = client.messages.stream({
  max_tokens: 30000,
  messages: [{ role: "user", content: "Write the trail guide." }],
  model: "claude-opus-5-6"
});
const message = await stream.finalMessage();
```

The viewer job needs to read the events itself, so it passes `stream: true` in the request instead. Either style avoids the `AnthropicError` that the SDK throws, when no `timeout` is set, for non-streaming requests with `max_tokens` above 21,333.